**Q: I assume the privacy-legal plugin drafts PIAs in one fixed Anthropic format whatever example I give it. True?**

No, the default format comes from your example. During setup, the cold-start-interview skill of the privacy-legal plugin (Anthropic's claude-for-legal repository) asks for one privacy impact assessment (PIA) that you're happy with and tells Claude to extract its structure as a template. Three elements are named: the section headings, the depth of analysis and the format of risk statements. That extracted template becomes the default output format for the pia-generation skill, which drafts new PIAs. Like every output of the plugin, those PIAs are drafts for attorney review.